**Q: I declined some security prompt in Claude Code and it quit on me. Have I locked myself out permanently?**

No. That prompt was the security approval dialog, shown because your organization's server-managed settings include some that need your approval. Declining it makes Claude Code exit with this message:

```text
Managed settings were not approved; exiting without applying them.
```

Claude Code doesn't remember a declined dialog, so it appears again the next time you start. Approve it then, and you continue under your organization's settings. If you declined because a listed setting looked unfamiliar, ask whoever maintains your organization's managed settings about it before you approve.